**Narrowing the geography allowlist stops running sessions too**

Removing a geography from a workspace's `allowed_inference_geos` has two effects on a Claude Managed Agents agent pinned to it. The agent can no longer start sessions, and any session in progress has its next turn refused instead of being allowed to carry on under the old rule. Both follow from repeated checking: at agent save, at session creation and at each turn. That enforcement lets the pin being checked, `inference_geo`, serve as a residency control.